Platform names in the TRES Finance GraphQL API change case depending on where they appear, according to the tres-rollup-rules skill of the TRES Finance plugin for Claude Code. In query filters they are lowercase, as in `asset(platform: "ethereum")`. In mutation inputs they are uppercase enums, as in `rule.platform: ETHEREUM` when creating a rollup rule that aggregates sub-transactions. The values that queries return are uppercase as well.